Error rates are an incomplete health signal for apps built on the Claude Messages API, because they leave out classifier refusals. When a safety classifier declines a request, the HTTP status is still 200, so the call looks successful. Refusals need their own counter, driven by a check of `stop_reason`. With the Python SDK, where `response` is the result of `client.messages.create` and `refusal_count` is your own variable:

```python
if response.stop_reason == "refusal":
    refusal_count += 1
```